`run_tests` is an example of a custom tool, one that the developer defines, on a Claude Managed Agents (beta) agent. Its entry in the `tools` array of `client.beta.agents.create` (TypeScript SDK) has `type: "custom"`, a description, an object `input_schema` and a permission policy. The schema has one required property, the string `test_path`. Under the `auto` policy a call can pause for approval.

```typescript
{
  type: "custom",
  name: "run_tests",
  description: "Run the test suite",
  input_schema: {
    type: "object",
    properties: {
      test_path: { type: "string", description: "Path to test file" },
    },
    required: ["test_path"],
  },
  permission_policy: { type: "auto" },
}
```